**Retrospective: three wrong assumptions in a shipment-tracing agent**

Our shipment-tracing agent runs on the Claude Messages API with Claude Opus 5.6. It looks up an order, then a carrier record, then whatever those results point to. The planning notes that we wrote before launch contained three errors, and all three involve interleaved thinking, the reasoning that Claude can do after one tool returns and before it calls the next.

**Background we missed.** Nobody had enabled interleaved thinking, so the notes treated it as absent. The Messages API has it on by default as one part of adaptive thinking, the mode in which Claude determines when a result needs more thought. There was no separate switch to flip.

**Assumption 1: thinking is paid for once.** The estimate listed thinking under output only. A round of thinking is charged as output when Claude produces it, and it is then charged as input for the rest of that turn. The corrected estimate has both lines.

**Assumption 2: `max_tokens` limits the job.** We set `max_tokens=16000` and read it as a ceiling on the whole investigation. The limit applies to one request at a time, and a tool loop consists of many requests, so the loop as a whole was unbounded by it. A task budget is the feature that gives Claude a target for the turn.

**Assumption 3: removing a thinking block is cheap.** The notes proposed clearing thinking blocks from the history. Interleaving puts more of those blocks between tool results, which means that dropping or clearing one invalidates a larger part of the cache. We now return each response whole, thinking blocks included, along with the next tool result.